**Reference: Tool Names in the Tana Listing for Claude**

Tana, a product whose Claude marketplace listing says it turns meetings into shipped work and structured knowledge, publishes the names of its tools on that listing. A tool is a named operation made available to Claude through the connection. The listing presents the names alphabetically; the groups below sort them by the subject each name points to.

| Group | Tools included in the listing |
|---|---|
| Calendars, events and meetings | `listCalendars`, `listEvents`, `readEvent`, `createEvent`, `readFullTranscript` |
| Context retrieval | `contextRetrieval` |
| Items and documents | `getItemInfo`, `createItems`, `deleteItems`, `pinItem`, `moveDocuments`, `listEdges`, `manipulateTable`, `createArtifact`, `generateImageDocuments` |
| Types | `getTypes`, `manageTypes` |
| Spaces and sharing | `manageSpace`, `manageAccess`, `getShareLink` |
| Proposals | `listProposals`, `approveProposals` |
| Agents and skills | `createAgent`, `createSkill` |

Every name is written in camel case, and most begin with a verb. Five start with "create": `createAgent`, `createArtifact`, `createEvent`, `createItems` and `createSkill`. Four start with "list": `listCalendars`, `listEdges`, `listEvents` and `listProposals`. The "manage" prefix appears on `manageAccess`, `manageSpace` and `manageTypes`, and the "get" prefix on `getItemInfo`, `getShareLink` and `getTypes`. Both tools that begin with "read" belong to the meeting group, namely `readEvent` and `readFullTranscript`. The exception to the verb-first pattern is `contextRetrieval`.

Singular and plural forms vary and are part of the exact name. The Tana listing has `createItems` and `deleteItems` in the plural but `pinItem` in the singular, and it has `listEvents` alongside `readEvent` and `createEvent`.